To report failed calls, a genealogy site converts the exception from the Claude API to a string and cuts pieces out of it with regular expressions. The patterns are fragile and often return nothing.

In the Anthropic Python SDK (latest version), `anthropic.APIStatusError` already exposes each part of the error response as an attribute:

```python
except anthropic.APIStatusError as e:
    print(e.request_id)   # request_id
    print(e.status_code)  # HTTP status
    print(e.type)         # error.type
    print(e.api_message)  # error.message
    print(e.details)      # error.details if any
    print(e.error_code)   # error.details.error_code if any
```

Two names differ from the response fields: the message is read from `api_message`, and the code nested at `error.details.error_code` is read directly from `error_code`. Both `e.details` and `e.error_code` hold a value only when the response includes them, so the site's report should not depend on either being filled in.